**Files API status in the Anthropic Ruby SDK**

The Files API, the part of Claude Platform that stores uploaded files so messages can refer to them by ID, has left beta. Ruby code reaches it through `client.files` and sends no beta header. This depends on the SDK release: it works with Anthropic Ruby SDK 1.64.0 or later.

```ruby
require "pathname"

file = client.files.upload(
  file: Anthropic::FilePart.new(Pathname("report.pdf"), content_type: "application/pdf")
)
```

The upload above is complete as written, with no beta header added.